**A teammate added `if (hasToolUse && message.stop_reason === "end_turn") break;` to our Claude streaming loop. Is that dead code?**

It handles a real case. After a fallback, a turn can finish with `stop_reason` set to `"end_turn"` while its content still includes the `tool_use` call from the model that refused. That call should not run, so in the TypeScript SDK's beta tool runner the loop breaks there:

```typescript
for await (const messageStream of runner) {
  for await (const event of messageStream) { /* render */ }
  const message = await messageStream.finalMessage();
  const hasToolUse = message.content.some((b) => b.type === "tool_use");
  if (hasToolUse && message.stop_reason === "end_turn") break;
}
```

`runner` is created by `client.beta.messages.toolRunner` with `stream: true`. Both conditions are needed: the turn holds a tool call, and it ended with `end_turn`.